**Ordering the steps of a Zoom Contact Center integration**

To take a Zoom Contact Center integration from startup to shutdown, a developer first initializes context and then works out which engagement context is active. Next the channel service or client is built or initialized, and callbacks are registered before any UI is launched. Only then does the channel view start. The integration processes status and context events, and finally ends and cleans up. These seven steps are what the partner-built Zoom plugin for Claude calls the Canonical Lifecycle.